**`uuid`, `{org_uuid}`, and `organization_uuid`**

`uuid` on a List organizations record is the canonical organization identifier for later lookups in the Claude Compliance API. Two other names hold the identical value. One is `{org_uuid}`, the path parameter on per-organization endpoints, as in `/v1/compliance/organizations/{org_uuid}/users`. The other is `organization_uuid`, found on Activity Feed, chat, project, and session records. Since the values match, `uuid` and `organization_uuid` can be joined directly.